A fourth browser sign-in, or a seventh active sign-in to one Claude application such as Claude Desktop, costs the user an existing session. The one removed is of the same kind as the new sign-in and is the one due to expire soonest. This follows from the session limits in Claude for Government: three browser sessions overall and six sessions per Claude application.